**Q: What string format works for the `content` of a `view` result in Claude's text editor tool? Raw file text, or something structured?**

A plain string works. With the text editor tool (`str_replace_based_edit_tool`) on the Claude API, your application can put each line's number in front of it and join the lines with `\n`, so line 19 of `primes.py` arrives as `19:     for num in range(2, limit + 1)`. In Python:

```python
def number_lines(text):
    return "\n".join(f"{n}: {line}" for n, line in enumerate(text.split("\n"), start=1))
```

You aren't required to add the numbers. Two parameters rely on them, though: `view_range`, which selects a span of lines to read, and `insert_line`, which picks where new text is placed. Numbered output is essential for using either of those accurately.